**List project attachments: two entry types, two content calls**

List project attachments, a Compliance API endpoint for Claude Enterprise organizations, tags every entry with a `type`. The value is either `project_file`, a file upload, or `project_doc`, a plain-text document. The two don't share a content endpoint. Fetch a `project_file` with Download file content and a `project_doc` with Get project document content. Any code that walks the list has to make that choice for each entry.